"Which caps did we set ourselves, and what does this team actually get?" asks the infrastructure lead at an insurance-quote chatbot company that splits its Claude usage into workspaces. Both halves of the question go to one Rate Limits API endpoint on Claude Platform: `/v1/organizations/workspaces/{workspace_id}/rate_limits`, called with Admin API credentials.

By default it returns only overrides, meaning limits stored on that single workspace. That answers the first half. For the second half, `include_inherited=true` adds the values the workspace inherits from the organization:

```python
import anthropic

client = anthropic.Anthropic()

rate_limits = client.organization.workspaces.rate_limits.list(
    "wrkspc_01JwQvzr7rXLA5AGx3HKfFUJ",
    include_inherited=True,
)
```

The parameter defaults to `false`, and a non-boolean value returns a 400 error. In the fuller response, each limit's `source.type` is `workspace` for an override or `organization` for an inherited value.